`SDKContextUsage` is the structured `/context` report that the TypeScript Agent SDK carries as `context_usage` on an `SDKAssistantMessage`; Agent SDK v0.3.232 and later export the type. Claude Code computes this report by making token-counting API requests. Those requests don't appear in the Agent SDK message stream, so an application iterating over messages sees the finished report but not the counting calls behind it.